An operations lead at a land conservation trust is rolling out Claude to colleagues. Files are scattered across folders, the trust has a distinct writing style, and staff keep asking what they're allowed to do with AI.

The Claude for Nonprofits plugin, which comes installed for every verified nonprofit, addresses these points in its setup stage. Anthropic describes that stage as setting up Claude responsibly with security, governance, and context. The organization can do three things: map where its files and records live, teach Claude how the organization writes, and tell staff what its AI policy allows. Anthropic adds that the organization's data isn't used to train its models by default. Giving Claude this context is the starting step, and the plugin's ready-made skills for marketing, hiring, fundraising, and donor relations come after it.